A newsroom's archive-tagging app already drives Claude Managed Agents through the SDK, and a few maintenance scripts use the `ant` CLI. The team is moving the whole agent system onto its own cloud account and has budgeted weeks for rewriting the client code.

A new client isn't needed to talk to a self-hosted Claude Managed Agents server. That server is the service as you run it, with its own database, and it has the same API as the hosted service that Anthropic runs. Applications and scripts reach it with the SDK or the `ant` CLI, and the rest of the Managed Agents documentation applies to it.

There are exceptions, because some features exist only on the hosted service. Before committing to the move, the team should check whether the archive-tagging app depends on any hosted-only feature.